Effective, efficient, ethical, and safe: these four qualities describe how educators should be empowered to use AI in their teaching practice. That aim, together with expanding AI Fluency, is the shared commitment behind a course on Claude Academy. Anthropic and Teach For America are the partners who hold it, and their course is AI Fluency for K-12 Educators.